Choosing between the Fable and Mythos model of the same version makes no difference to the tentative retirement date on Anthropic-operated platforms, the Claude API included. Not sooner than November 9, 2027 applies to both `claude-fable-5-2` and `claude-mythos-5-2`; September 1, 2027 to `claude-fable-5-1` and `claude-mythos-5-1`; June 9, 2027 to `claude-fable-5` and `claude-mythos-5`. Each of these is fully supported (Active). One Mythos model is functional but no longer recommended, deprecated on June 9, 2026 with retirement still to be announced: `claude-mythos-preview`.